Why would a request for advice near the end of a long Claude Managed Agents (beta) session consume more input tokens than a request to plan the approach at the beginning? The model giving the advice receives the conversation that the primary thread has built up so far, and by the end of the session that conversation is longer. This happens on each request, because it is how an advisor consultation works. The advisor is the model set in the `advisor` field of the agent's `multiagent` block, on platforms other than Amazon Bedrock.